A veterinary telehealth service is writing a runbook for its triage chatbot. The on-call engineers know that the company once bought reserved Claude API capacity, but nobody has written down what that purchase covers.

The reserved capacity is a Priority Tier commitment. Priority Tier is the service tier whose requests the API prioritizes over all others. The runbook entry needs four values from the company's commitment:

1. The number of input tokens per minute.
2. The number of output tokens per minute.
3. The commitment duration.
4. The specific model version.

Both token figures matter during an incident, because a request is assigned to Priority Tier when the organization has enough input capacity and enough output capacity per minute. The runbook should also record that service tiers are legacy and that commitments are no longer sold, although an existing one stays usable through its contract end date.